**Do any of the Claude trace partners deal with security too, or is it all pure observability?**

Datadog and Splunk both name security alongside observability. Datadog offers AI-powered observability and security, and Splunk is for observing, evaluating and securing agents. Both are Anthropic partners that accept OpenTelemetry traces from the Claude API and the Anthropic SDK, covering Messages API requests, tool uses and Managed Agents sessions. The difference in wording is that Splunk's description is aimed at agents and adds evaluation, while Datadog's isn't limited to agents. If another security-minded platform suits you better, it can receive Claude traces as well, provided that it accepts OTLP, the OpenTelemetry Protocol.